Austin Lau's Claude Code marketing workflows, a Figma plugin that generates ad creative variations and a Google Ads copy workflow that exports upload-ready CSV files, had been shown to people both inside and outside Anthropic by early 2026. Anthropic's January 26, 2026 article reports that Lau, a growth marketer at the company, had demoed them to colleagues and customers, and that they all had the same reaction: "why haven't we done this?"